**ankra-alerts-webhooks**

`ankra-alerts-webhooks` is the Ankra plugin's skill for routing Ankra's platform notifications. It can send them to Slack, Microsoft Teams, Discord, PagerDuty or a custom webhook. The skill works with two pieces: destinations, which are webhook URLs or bot channels, and routing rules, which filter notifications by attributes such as their kind. The Ankra plugin is listed in the Claude marketplace for Kubernetes work on Ankra.